**Worked example: a security questionnaire with the Loopio plugin for Claude**

Suppose a proposal manager whose company uses Loopio, an RFP (request for proposal) and proposal response platform, has a security questionnaire to complete and has added the Loopio plugin to Claude. Loopio's Claude Marketplace listing says the plugin helps users respond faster to entire RFPs, security questionnaires and DDQs (due diligence questionnaires) with approved content. The steps below match the listed capabilities to the plugin's tools by name.

1. **Locate the work.** The plugin's five project tools are `list_projects`, `create_project`, `list_project_entries`, `create_project_entry` and `update_project_entry`. The manager looks for the questionnaire among existing projects and their entries, or creates a project and entries for it.

2. **Begin generating.** The tool named for starting an answer is `start_generate_answer`.

3. **Follow progress and review.** The listing says users can track progress and review results. The corresponding tool names are `get_generate_answer_status` and `get_generate_answer_result`.

4. **Check where answers come from.** Loopio's listing promises visibility into the content sources that answers are drawn from. The fourth answer-generation tool is `list_generate_answer_sources`.

5. **Refine and save.** If a draft needs rewording, the manager can refine the answer and save it to a Loopio project entry directly from Claude, a capability the listing files under "Respond Easily." The project tools named for writing to entries are `create_project_entry` and `update_project_entry`.